Breaking out of the stream loop at the first idle event can be too early when a background tool hasn't yet sent its result. The turn is still open because a call waits on the client, and Claude Managed Agents (beta) signals this with `stop_reason.type` equal to `requires_action` on the `session.status_idle` event. A simple async tools client keeps reading in that case. It stops when the idle event has a different stop reason, such as `end_turn` for a finished turn, or when `session.status_terminated` comes through.

```python
if event.type == "session.status_idle" and event.stop_reason.type != "requires_action":
    break
```